**The HIPAA status I found is written about Managed Agents as a whole. Memory stores have their own endpoints and their own beta header, so could they be classified separately?**

They are not. The HIPAA ineligibility of Claude Managed Agents applies to all of its sub-features, and memory stores are one of them. A memory store is the beta feature that lets an agent keep information, such as user preferences or project conventions, across sessions, and its listed HIPAA status is "Not eligible."

Be careful not to borrow the exception from a different data handling category. Zero data retention (ZDR) has one, for self-hosted Managed Agents under Legacy ZDR, but that exception is stated for ZDR only. The HIPAA status comes with no comparable exception.